**We have two OAuth apps. Which one does the link status refer to?**

*Reading `connection_status.type` from a Claude user profile. Which app does it describe, and can I trust it for billing?*

It describes the profile's connection to the app whose client ID you sent in `oauth_app_id` on `GET /v1/user_profiles/{id}`. Expect one of three values: `connected` (a connection to that app is active), `disconnected` (the profile was linked and its connections have ended) or `not_connected` (it was never linked to that app).

As for billing, `connected` doesn't promise that a request bills the customer. Every request that bills a customer still needs handling for the `403` codes and the two `402` billing errors. All of this is part of Claude Platform OAuth linked billing, a Beta Service.